# Design note: raw content blocks in a Rust MCP client

**Context.** The Rust client in the Model Context Protocol (MCP) "Build an MCP client" tutorial, docs version 2026-07-28, sends queries to `claude-haiku-5-5` through the Anthropic Messages API. That model may think before it answers, so a reply can hold a thinking block with a `signature` alongside other content blocks.

**Constraint.** An assistant turn is fed straight back to the API on the next request. Claude requires the blocks it sent to come back unchanged, with the thinking block's `signature` included. A narrower Rust type that models only some fields would lose the rest when the block is serialised again.

**Decision 1: call the API directly.** The client uses the `reqwest` crate against the Messages API, because a direct call preserves each reply's content blocks verbatim.

**Decision 2: leave the blocks untyped.** One conversation turn is a role plus a list of raw `serde_json::Value` blocks:

```rust
#[derive(Serialize, Clone)]
struct Message {
    role: &'static str,
    content: Vec<Value>,
}
```

The role is `"user"` or `"assistant"`, set by the constructors `Message::user` and `Message::assistant`. Whatever JSON the API returned goes back as it arrived.

**Decision 3: budget tokens for thinking.** The `max_tokens` limit caps thinking and the reply together, so it has to leave room for both:

```rust
const MODEL_ANTHROPIC: &str = "claude-haiku-5-5";
const MAX_TOKENS: u32 = 10000;
```